**What Rust code can do to a memory version**

Memory versions cannot be created, updated or deleted through the memory versions client of the Anthropic Rust SDK, because that beta client offers just three operations: fetching one version, listing versions and redacting a version. Redaction is a `POST` to `/v1/memory_stores/{memory_store_id}/memory_versions/{memory_version_id}/redact` that yields a `BetaManagedAgentsMemoryVersion`. To send it, pass `MemoryVersionRedactParams` to `redact` on `client.beta().memory_stores().memory_versions()`, where `retrieve` and `list` also live.

```rust
// version is a MemoryVersionRedactParams
client
    .beta()
    .memory_stores()
    .memory_versions()
    .redact(version)
    .await
```